**Review checklist for plans from the Anthropic Terraform provider**

Several releases of the provider changed what a plan shows. A reviewer can check four things before approving an apply.

**Are there warnings?** From 0.4.0 (2026-12-18), a plan warns about six easy-to-miss kinds of change:

- turning off the Compliance API
- exporting prompts and responses from all workspaces
- possibly sending prompts and responses to a new host
- making a telemetry destination cover every AWS Region
- clearing `enabled` on a Claude Tag channel or workspace
- leaving a scheduled deployment with no budget

A run that passed before still passes.

**Is a move out of beta mixed with other changes?** When a skill, RBAC group or RBAC group member switches to its type without `beta_` through a `moved` block, the move should be applied first. Until then, any plan that changes or destroys the resource shows values that the configuration marks as sensitive. An update that changes nothing is expected on a resource with such a value.

**Does an agent's permission policy change?** After the upgrade to 0.2.0 (2026-12-15), an `anthropic_beta_agent` plans one update if a policy differs from the default where the configuration writes none, whether in a `default_config` or on a tool listed in `configs`. On `agent_toolset_20260401`, the update loosens the policy to `always_allow`. Keeping a policy is done before upgrading, by writing it in the configuration or by listing the `default_config` or `configs` that holds it in `ignore_changes`.

**Is a webhook URL hidden?** Since 0.2.0, `(sensitive value)` appears for the `url` of `anthropic_beta_organization_webhook` and its two data sources, as it can carry a credential. A root module output that passes it on needs `sensitive = true`, or it fails with "Output refers to sensitive values".